Halfway through a nightly sync, Amira's job crashes with a 400 error. The job walks through a bot identity's workspaces page by page, and a colleague happened to be reorganizing access at the same time. Retrying the identical request does not help.

Her pagination cursor has probably gone stale. On the Claude API's List Workspaces For Service Account endpoint, `GET /v1/organizations/service_accounts/{service_account_id}/workspaces`, a `page` cursor that does not match an active membership returns a 400 invalid-request error. Three events make a cursor stop matching: the membership is removed, the workspace is deleted, or the service account is archived.

Recovery means restarting pagination from the first page, so Amira has her job drop the `page` parameter and begin again. If archiving was the cause, that fresh request returns an empty list. The job authenticates with an `org:admin` OAuth access token, as Admin API keys are not accepted.